**Q: Official docs for Zoom Rivet: where?**

Three places count as canonical, according to the Rivet Reference Map in the partner-built Zoom plugin for Claude (GitHub repository anthropics/knowledge-work-plugins). Rivet here means Zoom's JavaScript package `@zoom/rivet`.

- The product docs are at https://developers.zoom.us/docs/rivet/
- The JavaScript docs are at https://developers.zoom.us/docs/rivet/javascript/
- The TypeDoc reference is at https://zoom.github.io/rivet-javascript/modules.html

The first two are on developers.zoom.us, with the JavaScript docs nested under the product docs path, while the TypeDoc reference is on zoom.github.io. The map draws its list of the package's seven modules, Accounts through Video SDK, from the TypeDoc module index.